To choose which language to talk with Claude in, or which language to speak prompts in, a user of Claude for iOS or Android looks for a Language option. It appears under Voice mode for talking with Claude and under Dictation for spoken prompts. Both are reached, according to Anthropic's December 17, 2026 Claude changelog entry, by going to Settings > Voice and dictation.